Rosa handles IT for an architecture firm of forty people. The firm has no device management tool, and she doesn't want to host a server whose only job is handing settings to laptops. She still has to set up Claude Desktop on third-party (3P), which connects to the firm's own inference provider.

The Enterprise Admin Console fits her case. Administrators edit the configuration there in a browser, and neither an MDM profile nor a bootstrap server is needed. The configuration lives in the organization's settings on claude.ai, which Anthropic hosts. Rosa fills in the fields once, each architect signs in with a work account, and the app downloads the settings that apply to that person. If a laptop already carries an MDM profile, that profile can still decide some settings or keep the laptop off the console.